`CLAUDE_GATEWAY_LOG_LEVEL=error` hides the `WARNING` line that the Claude apps gateway writes on every start to remind the operator to keep the gateway off the public internet. That line appears whatever the network setup is.

```bash
export CLAUDE_GATEWAY_LOG_LEVEL=error
```

The setting has a cost: from the operational log, the log collector then receives only `ERROR` lines, so other warnings disappear as well. Audit events are still emitted at this level.